**Locating a confirmed tool use in a Managed Agents trace**

A tool use that waited for a `user.tool_confirmation` event has its span in the turn that began because of the confirmation, so that is the turn to inspect. This holds for Managed Agents without async tools, where the Claude API attaches a tool span to the turn during which the tool runs. In the OpenTelemetry trace, that parent span is called `anthropic.session.turn`.